**`name` and `description` update entries**

The `name` and `description` entries can appear in the `updates` array of an `environment_updated` activity, which the Claude Compliance API returns from `GET /v1/compliance/activities`. Each signals that the environment's name or its description was changed. Neither entry has any field besides `type`, and the name and description text are never recorded.

```json
{
  "updates": [
    { "type": "name" },
    { "type": "description" }
  ]
}
```